How much human review a piece of code receives can depend on its risk. Payments and authentication code sits at the high end, where people look at each step between spec and release. A small, well-tested change needs people to go over test results and findings. For a prototype or throwaway script, at the low end, reviewing the output is enough. These levels are called critical, routine and exploration, respectively, in the risk diagram of Anthropic's December 17, 2026 article "The path to an AI-native SDLC: where and how to start."